Traffic from a platform that offers its customers zero data retention (ZDR) on Covered Models falls into three groups, and under the Legacy ZDR setup each group gets its own workspace in the Claude Console. The company's development, testing, and eval usage goes to "Internal." Requests for customers whose ZDR eligibility the platform has confirmed go to "Eligible customers." Covered Model requests for everyone else are subject to 30-day data retention and go to "All other customers." Separate organizations aren't needed, because one organization can hold all three workspaces.